Setting `limit` to 10 and receiving far more than 10 results is expected with some clients of the beta Claude Tag API for Claude Enterprise organizations. The value sizes each page, and both the SDK's auto-paginating iterator and the `ant` CLI keep fetching further pages automatically. Two approaches leave each page request to the developer: calling the API with cURL, and running the CLI with `--format raw`.